A developer of a Go file-organizing agent gives it an always-allow policy. The struct for that policy had just one field, which stated its kind. Upgrading removes the constant that filled the field, leaving him unsure how to write a value with nothing to set.

Version 2 of the Claude API Go SDK (API version `2026-10-21`) offers two ways. A struct whose only field was its one-value `Type` now has a constructor, such as the beta `NewBetaManagedAgentsAlwaysAllowPolicyParam()`. When the struct is a member of a union, a type that holds one of several variants, a pointer to the empty struct works too, because `Type` marshals as its one value when omitted.

```go
// Constructor
anthropic.NewBetaManagedAgentsAlwaysAllowPolicyParam()

// Field inside the union's struct literal
OfAlwaysAllow: &anthropic.BetaManagedAgentsAlwaysAllowPolicyParam{}
```